**Q: I run a website and assumed that visits from Claude's hosted browser would come from the same IP block as MCP connector calls. Is that so?**

Claude's hosted browser has its own published list, so check that one. The browser uses the IP addresses that appear under `Claude-Agent` at claude.com/.well-known/sail. Those addresses can change over time, which means a copy pasted into your configuration may go stale. The fixed outbound ranges used for traffic such as connectors are published separately and don't change without notice. Anthropic's support site has further detail in an article on how Anthropic-hosted browsers identify themselves when they browse the web on a user's behalf.